# Shell walkthrough: paging through a project's attachment list

This Bash loop reads every attachment entry of one Claude Enterprise project from the Compliance API. It needs `curl`, `jq` and a Compliance Access Key with `read:compliance_user_data`.

```bash
url="https://api.anthropic.com/v1/compliance/apps/projects/$PROJECT_ID/attachments"
args=()
while true; do
  body=$(curl --fail-with-body -sS -G "$url" "${args[@]}" \
    -H "x-api-key: $ANTHROPIC_COMPLIANCE_ACCESS_KEY" \
    -H "anthropic-version: 2026-10-21") || exit 1
  echo "$body" | jq -r '.data[] | [.type, .id, .filename] | @tsv'
  [ "$(echo "$body" | jq -r '.has_more')" = "true" ] || break
  args=(--data-urlencode "page=$(echo "$body" | jq -r '.next_page')")
done
```

**The request.** List project attachments is a `GET` with two headers: the key in `x-api-key`, and `anthropic-version: 2026-10-21`.

**The envelope.** Three top-level fields come back. `data` holds the entries, `has_more` says whether to continue, and `next_page` is an opaque token that goes into the `page` query parameter of the following call. The loop ends only when `has_more` is `false`, because a page can be empty while more pages remain.

**The columns.** The script prints `type`, `id` and `filename`. Together with `created_at` and `mime_type`, these appear on both entries of the sample response, while `size_bytes` and `md5` appear only on its `project_file` entry.

**The next step.** `type` is printed first because it decides how to fetch content. It is either `project_file` or `project_doc`, each has its own content endpoint (Download file content and Get project document content respectively), and the consumer must branch on it entry by entry.

**A limit on saved output.** In the new projects experience, where a project is one ongoing conversation that Claude coordinates, a file receives a fresh ID whenever it is saved. An ID printed earlier can therefore return 404 although the file still exists. Rerun the loop to get the current ID.